**Async tools: qualifying contents and eligible tools**

Async tools count as used in a Claude Messages API request as soon as one of three items is present: the wait tool, a running result, or a late result. A running result is a `tool_result` block that sets `status: "running"`, and a late result follows an earlier result of the same call. Both kinds are restricted. The call must belong to a custom tool that the request defines, or the API returns a 400 `invalid_request_error`.